The beta header `managed-agents-2026-04-01` is the one used for workflow runs in Claude Managed Agents. A workflow run is the execution of a program that an agent writes to run many agents and combine what they return. The feature has beta status, and it is offered in beta on three platforms: the Claude API, Claude Platform on AWS, and Claude Models on Google Cloud (Anthropic managed).